A farm-weather briefing service runs a script that collects Claude token counts "from this moment, thirty days back", using the office's local clock. The developer wants a clean profile before deciding what to optimize.

For a token profile from the Usage and Cost Analytics API, `starting_at` and `ending_at` define the range, and both should fall on UTC midnights rather than on the current local time. The request also sets `limit=1000`:

```
GET /v1/organizations/analytics/usage?group_by[]=model&time_bucket_width=1d&starting_at=<UTC midnight>&ending_at=<UTC midnight>&limit=1000
```

The API has date limits, row paging and rules for empty results. These shape every read, so the developer should learn them before the first query instead of assuming that one response tells the whole story. A matching dollar profile from `GET /v1/organizations/analytics/cost` uses the same range.